**Round trips and scripts: two ways for Claude to chain tools**

Standard tool use on the Claude API proceeds one step at a time. Claude calls a tool, the result is placed in its context, Claude reasons over that result, and only then does it issue the next call. Each cycle is a *round trip*. A task that reads a profile, looks up orders and checks inventory in sequence costs three of them. Every trip adds latency and tokens, and most of the intermediate data is never needed again.

*Programmatic tool calling* (PTC) changes the unit of work from the call to the script. Claude writes code in which tools are invoked as functions, and that code runs in the code execution container, which Anthropic hosts.

A tool call made from inside the script follows three steps:

1. The container pauses.
2. The call is executed, either client-side by the developer's application or server-side on Anthropic infrastructure.
3. The result goes back to the running code. It does not enter Claude's context.

Because results arrive as data in a program, the script can loop over them, filter them and branch on them with ordinary control flow. Claude receives only what the script finally outputs. Token cost therefore follows the size of that final output and not the size of the intermediate results.

Two conditions point to PTC over standard tool use: the task involves many sequential tool calls, or the intermediate results are large and should be filtered before they reach the context window.